Claude Cowork spread at Mercado Libre from finance to marketing, HR, legal, compliance, and the business and commercial teams, according to Anthropic's case study. It reached more than 26,500 people across these teams, and 78% of them were active every week. Some procurement teams built their own Claude-powered agents to field supplier questions without involving IT.